**What do teams typically get wrong with each Claude Code extension?**

Anthropic's article "How Claude Code works in large codebases" names one common confusion per component. With CLAUDE.md context files, teams store reusable expertise there that belongs in a skill. With hooks (event-triggered scripts), they rely on prompts for things that should run automatically. With skills (on-demand instruction packages), they load everything into CLAUDE.md instead. With plugins, which bundle skills, hooks and MCP configs, they let good setups stay tribal. With language server protocol (LSP) integration, they assume it is automatic. With MCP servers, which connect Claude to external tools and data, they build connections before the basics are working. With subagents, the mistake is running exploration and editing in the same session.